**I'm fairly new to all this. My team builds on the Claude API through the Claude Console, and I saw there's a Plugins API under `/v1/organizations/plugins`. Can we use it?**

Not from a Console organization. Anthropic's Plugins API is available to Claude Enterprise organizations only, and Claude Platform (Claude Console) organizations are excluded. There is a second exclusion as well: organizations with HIPAA readiness enabled can't use it. So endpoints such as Download Plugin Version Archive, which returns a plugin version's `.zip` file, work only for a Claude Enterprise organization that doesn't have HIPAA readiness enabled.